**Since workload authorization grants leave me no secret to store, I figured they'd qualify for zero data retention. Right? What about HIPAA?**

That assumption is wrong. Workload authorization grants, the beta feature that lets an agent in Claude Managed Agents call an MCP server as itself, are not eligible for zero data retention (ZDR). Sessions are stateful resources, and their transcripts remain until you delete them. One exception exists: self-hosted Managed Agents under Legacy ZDR.

HIPAA eligibility is also absent. That isn't specific to `wag` credentials, because the ineligibility covers all Managed Agents sub-features. The endpoints this data handling applies to are `/v1/agents`, `/v1/sessions`, and `/v1/environments`.